OAuth Dynamic Client Registration (DCR, RFC 7591) lets a client register just in time by sending its metadata to a registration endpoint on the authorization server. SEP-991, the Model Context Protocol proposal created on 2025-07-07, points out that ratification has not made DCR easy to use. Developers face a number of implementation challenges with it in an open ecosystem such as MCP. SEP-991 names those challenges as its motivation for adopting OAuth Client ID Metadata Documents, in which an HTTPS URL serves as the client ID, even though that specification was only a draft.